Bug reports for a ham-radio exam tutor on Claude Opus 5.5 should quote the exact piece of earlier reasoning that went missing, and the developer expected to hunt for it by hand.

The Messages API already gives the address. With the beta header `thinking-binding-controls-2026-08-01`, the response's `input_transformations` array holds one entry for each replayed `thinking` block that was dropped or failed a check. An entry has three fields: `type` (what happened), `path` (where the block sits) and `reason` (why).

```json
{"type": "thinking_dropped", "path": "messages.7.content.0", "reason": "prefix_binding_mismatch"}
```

The `path` indexes the `messages` array as the client sent it, so resolve it against the saved request body rather than against a display transcript:

```python
_, m, _, c = entry["path"].split(".")
block = sent_body["messages"][int(m)]["content"][int(c)]
```